**Q: I want a live status line in my UI showing what Claude Fable 5.1 is up to between tool calls. What do I set in the Claude API request?**

Set `display: "updates"` in the `thinking` configuration. This option is in beta and needs the header `thinking-display-updates-2026-08-18`. Claude Fable 5.1's progress updates, its short notes on what it just found and what comes next, arrive as `thinking` blocks. Render each non-empty block as a status line. The alternative is `display: "summarized"`, which returns the same progress updates along with summarized reasoning. Leaving the setting alone won't work for this purpose, because the default `thinking.display` is `"omitted"`, and under it the progress-update blocks are empty.